The operator of a factory maintenance assistant caches a thick equipment manual with every Claude conversation. After adding the refusal's token to retries on a second model, she sees that input and output tokens cost the same as before, and wonders what was actually discounted.

Fallback credit, in beta on the Messages API, covers one thing: the tokens that the first model read from its prompt cache. Each model has its own cache, so a retry elsewhere normally writes the conversation again, and writes cost more than reads. With `fallback_credit_token`, that previously read part is billed at the read price, which differs by model. The refusal and the retry's other tokens are billed as usual.

The effect is visible in the retry's `usage`. When `usage.fallback_credit` reports `redeemed`, the credited tokens have left `cache_creation_input_tokens` and appear in `cache_read_input_tokens`.